Explaining what an eval metric means, what unit it uses and which qualifiers apply takes more room than a legend offers. The full viewer for `/claude-api build-eval` reports cuts off long names with an ellipsis because its legend is narrow. The longer explanation for a Claude app's metric is written in `metrics.md`. The short name, at most 14 characters, goes in the metric's `label` in `_state.json`.